**Q: I added the provider allowlist to our server-managed settings. That locks down every Claude Code machine, correct?**

Not by itself. An `allowedProviders` list (the Claude Code managed setting, from v2.1.285 on, that names the services a machine may reach Claude through) set only in server-managed settings reaches only the sessions that fetch your organization's settings. Any session that doesn't fetch them never receives the list.

Treat the server-only list as a convenience for machines your device management tooling can't reach, and don't count on it as enforcement. For machines you do manage, put `allowedProviders` in the managed source that already carries the rest of your Claude Code policy.